Grant listings from hundreds of foundation websites flow through a nonprofit's funding-search agent, which also consults saved notes on past applications. During code review, someone notices that the developer never specified whether the agent may change those notes, assuming that silence meant look-only.

In Claude Managed Agents, the assumption is wrong. A memory store (beta; text documents that persist across sessions) attached without an `access` value is given `read_write` access. That matters when the agent processes untrusted input: fetched web content, user-supplied prompts, or third-party tool output. A successful prompt injection on one of those websites could write malicious content into the store, and later sessions would read it as trusted memory.

Since this agent only consults the notes, its entry in the session's `resources` array should state the mode:

```python
{"type": "memory_store", "memory_store_id": store.id, "access": "read_only"}
```